**`auto` borrows its pause from `always_ask`**

`auto` lets the server evaluate tool calls in Claude Managed Agents, but when the server reaches no determination the result is exactly the pause that `always_ask` produces. The call waits until the client sends a `user.tool_confirmation` event that allows or denies it, so adopting `auto` does not remove the need for approval code. Async tools narrow the pause: just the call that asks for confirmation waits, and the `session.status_idle` event might not come.